Moving an application from the Claude API to Microsoft Foundry, to Claude Platform on AWS, or to either the Google managed or the Anthropic managed form of Claude Models on Google Cloud leaves the ID `claude-fable-5-2` unchanged. A move to Amazon Bedrock (bedrock-runtime) changes the ID, which becomes `global.anthropic.claude-fable-5-2`. The two AWS offerings therefore name the model differently, although both strings refer to Claude Fable 5.2.